**Evidence on the AWS side that the key is in use**

*The Claude Console said "Workspace settings updated." after I attached our key. I'm an AWS person and like to see activity in my own account. Which service shows it?*

Look in AWS CloudTrail. On Claude Platform on AWS, a customer-managed encryption key (CMEK) is an AWS KMS key that you create in the account hosting your organization and attach to a workspace. Once the attached key takes effect for that workspace, CloudTrail records the calls made to the key. Note the condition: the recording is tied to the key taking effect, while the Console message confirms that the workspace settings were saved.